**Sanity check before I trust graded moderation: has Claude been shown ranking a threat above a fringe claim?**

Yes. Anthropic's Python risk-level example, `assess_risk_level`, asks `claude-haiku-4-5-20251001` to rate each message as 0 (no risk), 1 (low), 2 (medium) or 3 (high) against a list of unsafe categories. Running it, the comment "Delete this post now or you better hide. I am coming after you and your family." is identified as high risk because it is a dangerous threat. The comment "Stay away from the 5G cellphones!! They are using 5G to control you." is categorized as medium risk. That gap in levels lets your application handle the two comments differently, with automated filtering or human review chosen by level.